Subscribing to events from MCP servers was added to Claude Code in version 2.1.349, released on December 16, 2026. MCP (Model Context Protocol) servers are outside programs that Claude Code connects to, and this feature let a session subscribe to the events such a server sends. It shipped as an opt-in beta, so users had to choose to turn it on, and it was offered on the Pro, Max and Ultra plans.